**Maven Bio: Linked Life Sciences Data for Claude**

Maven Bio is a plugin in the Claude marketplace. Its listing sums up the coverage in one line: "Biopharma catalysts, pipelines, trials, deals, and the citable primary sources behind them." The plugin has two layers, structured records and the documents those records rest on.

According to the listing, Maven Bio gives Claude real-time structured life sciences data across eight kinds of record: drug products, companies, clinical trials, indications, deals, financings, mechanisms and targets. These records link to one another, and they also link to the source documents behind them.

The listing describes a three-step path from question to answer. A user asks in plain language. Claude then resolves the entity, meaning it works out which drug, company or other record the question refers to. Next it pulls the canonical records, the single authoritative entries for that entity, and finally it reads the primary source. Two examples in the listing show the result: a landscape query returns the programs in a given indication, and a claim about an approval traces back to the FDA letter itself.

Entity resolution comes first because one drug can go by more than one name. The Maven Bio connector maps messy names, aliases and internal codes to canonical entities. In the listing's illustration, "AZD6738" and "ceralasertib" land on the same drug, so a question phrased with either name reaches the same record.